Calling an external API such as VirusTotal, Slack or PagerDuty from a Falcon Fusion workflow is done with an HTTP action that uses a credential config reference. A workflow can also contain an inline Python script that the workflow engine runs directly. Both HTTP actions and inline Python are handled by CrowdStrike Falcon Fusion, a plugin in the Claude marketplace.